**Commands that expand past the permission check**

The permission check in Claude Code reads a limited amount of text, and a command's variables and substitutions can expand beyond that amount. Claude Code declines to run such a command. Having Claude rewrite it with fewer or shorter variables and substitutions is the remedy. You can identify the case by the message `This command's variables and substitutions expand to more text than the permission check reads, so it was not run`.